**`auto` for newly defined Managed Agents custom tools**

`auto` suits a new custom tool (one your application runs) in Claude Managed Agents when the tool doesn't need `always_ask` and your client reads `evaluated_permission` before executing each call. The policy relies on the tool's name and description, so the description should state what the tool changes. An existing tool's policy should stay as it is unless a change was asked for.

```json
{
  "type": "custom",
  "name": "rename_project",
  "description": "Change the display name of one project.",
  "input_schema": {
    "type": "object",
    "properties": { "new_name": { "type": "string" } },
    "required": ["new_name"]
  },
  "permission_policy": { "type": "auto" }
}
```